**One-click operations tailored to a user's business**

A person chatting with the Claude Agent SDK email-agent demo can run a concrete task, such as reminding a particular customer about an overdue invoice, by clicking once in the chat. These tasks are built around that person's own vendors, customers, workflow and business processes, and they are executable operations. Version 2 of the Actions Specification in the `anthropics/claude-agent-sdk-demos` repository calls such a highly specific operation an Action.